You might want to cover some Claude API calls for a customer yourself, such as a trial feature, while the customer pays for the rest. That split is possible because the payer is chosen on each request, in the beta feature called Linked billing. It isn't open to every operator, though. An organization that Anthropic has limited to billing customers has to bill the customer on its requests and can't pay for them itself.